Marek, a field ecologist, has two mismatched lists. One holds the street addresses of landowners, and the other holds coordinates logged at survey sites. He needs to know whether a tool he can add to Claude deals with converting in both directions.

Turning an address into coordinates is called geocoding, and going from coordinates back to an address is reverse geocoding. The TomTom Maps MCP Server, available as the TomTom Maps plugin in the Claude marketplace, has two geocoding tools named for these operations: `tomtom-geocode` and `tomtom-reverse-geocode`. By their names, the first corresponds to Marek's address list and the second to his coordinate list. Both are among the plugin's 15 tools, and he gets them through the "Add to Claude" link on the plugin's marketplace page.